A team that already has a planning doc in Claude may want a checklist whose ticks persist and look the same for everyone. The user stays in the existing chat and asks Claude to build a tracker from the doc, with a checkbox per priority and check marks that update and save even after closing. The tracker is a second artifact, an item Claude creates from a chat, and one conversation can yield several of them within what the plan allows.